Before presenting holdings to her board, a treasurer wants a second opinion on the numbers. The wallet balances in TRES Finance look plausible, but she would like them compared with an outside record and any mismatch written down.

That comparison is the job of `tres-asset-balance-validation`, a skill in the TRES Finance Plugin for Claude Code. The skill validates wallet balances in TRES Finance against DeBank and generates a discrepancy report, which covers both halves of her need: the check and a record of the differences. It is meant for moments when a user asks to validate, verify, cross-check or audit their TRES balances. She can therefore tell Claude Code, with the plugin added, that she wants to cross-check her TRES balances against DeBank, and then work from the discrepancy report.